The Claude API's beta List Federation Rule Workspaces endpoint can be called with curl as follows:

```bash
curl https://api.anthropic.com/v1/organizations/federation_rules/$FEDERATION_RULE_ID/workspaces \
    -H 'anthropic-version: 2026-10-21' \
    -H "Authorization: Bearer $ANTHROPIC_API_KEY"
```

The command returns the workspaces where the rule in `$FEDERATION_RULE_ID` is explicitly enabled. Despite its name, the `$ANTHROPIC_API_KEY` variable must hold an OAuth access token with the `org:admin` scope here, because Admin API keys are not accepted.